**Does an MCP tunnel client stay authorized once it's installed? (Claude Enterprise)**

*I figured the tunnel client authenticates once at install and is then good indefinitely. Is that wrong?*

Yes, that's wrong. The tunnel client depends on a connect token, the credential that lets it connect to the tunnel and receive the tunnel's requests. That token has a limited lifetime of 90, 180, or 365 days, selected by the Owner or Primary Owner who created it in claude.ai. Once it expires, requests fail.

Upkeep takes two parties. An Owner creates a new connect token for that tunnel, and you replace the old token with the new one. Find out which of the three lifetimes your current token has, and arrange the swap before the end date.